Whether to rely on lower-confidence sources is a lawyer's decision, and claude-for-legal's `/subpoena-triage` skill says it does not make that decision for them. So if a query to Westlaw, CourtListener, Trellis, Descrybe or a firm platform comes back with little or nothing on the forum's rule, variant or pinpoint, Claude is instructed to report the findings and halt instead of quietly substituting web search or model knowledge. Anthropic's skill names this rule "No silent supplement."